`search_patients` is the Python example handler in the pagination reference of the `fhir-developer` skill, part of Anthropic's Claude for Healthcare plugin. It is an async function registered with `@app.get("/Patient")`. Its parameters are `name`, `_count` (results per page, default 10) and `_offset` (starting index, default 0). The FHIR Bundle it returns takes `total` from a separate count query, `db.count_patients(name=name)`, rather than from the size of the page.

```python
@app.get("/Patient")
async def search_patients(
    name: str = None,
    _count: int = 10,
    _offset: int = 0
):
```

```python
"total": db.count_patients(name=name),
```